**What happens if a Claude API request uses an Agent Skill and leaves out `version`?**

The request runs the latest version of that Skill. In production this is risky, because Skills uploaded through the Skills API are shared across the workspace. As soon as anyone in the workspace uploads a new version, production agents that omit `version` start running it immediately, with no release on your side.

Production deployments should therefore pin each Skill to a specific version by setting `version`. A colleague can then upload a revision without altering what your live agents run, and you move to the new version deliberately, after it has passed the full evaluation suite and a security review.